A coding agent might use both a text editor tool and web search, and rely on its search findings long after old editor output has stopped mattering. Tool result clearing on the Claude API spares no tool by name unless told to. To protect the findings, list `web_search` in `exclude_tools` on the `clear_tool_uses_20250919` strategy of context editing (beta). Calls to a listed tool and the results it returned are then never cleared, though they keep taking up context.